**Why a tool's audit log shows Claude's account**

After an admin connects a tool to Claude Tag with Claude's own account, requests that Claude makes from Slack are recorded in the tool's audit log under that account. Seeing such an entry is one of the conditions for passing the check on a newly connected tool. The design behind it, in which Claude holds accounts of its own in the services it works with, is called agent identity, and it bears on access as well as auditing. Claude Tag, the product that runs Claude in Slack channels, is offered on Team and Enterprise plans.